**Which role do tool outputs use? I've been filtering for `role == "tool"` and getting nothing.**

That role doesn't exist in Inference hooks requests, which Anthropic sends to the AI security servers of Claude Enterprise organizations. Every entry in `messages` has a `role` of either `user` or `assistant`. Tool results sit under `user`, the same as in the public Messages API content model. To find them, look inside each entry's `content` array, where blocks are told apart by `type`: `text`, `tool_use`, `tool_result`, or `attachment`. A `text` block keeps its content in a `text` field:

```json
{ "role": "user", "content": [{ "type": "text", "text": "Summarize the attached report." }] }
```